**How do I retire an identity provider we registered for workload identity federation?**

*We set up an external identity provider for our Anthropic organization a while back and no longer use it. What call takes it out of service?*

Use the Claude API's Archive Federation Issuer endpoint, part of the beta organization API. A federation issuer is the record of an external OIDC identity provider that your organization trusts for workload identity federation (WIF). You archive one with a POST to a path that contains its ID:

```
POST /v1/organizations/federation_issuers/{federation_issuer_id}/archive
```

The call needs an OAuth access token with the `org:admin` scope. It fails with HTTP 400 while any non-archived federation rule still references the issuer.